After moving to a new town, a line cook needs part-time kitchen work close to his apartment and has no interest in reading postings from places that stopped hiring. The Snagajob plugin for Claude covers both needs. It searches for hourly and part-time jobs near the user, and a search can start from a job title, a location or an industry. He could begin with the title "line cook" and the name of his new town. If too many results come back, the plugin filters them by location, industry and job type, which lets him narrow the list to part-time roles. According to the Snagajob listing in the Claude marketplace, the jobs he browses come from employers actively hiring near him.